**Q: The root cause box on an 8D looks like it wants one answer. What goes there when the investigation isn't settled?**

The root-cause-capa skill in the Claude for Manufacturing plugin tells Claude to write D4 (Root cause) as the leading candidate cause with its ranking and contradicting evidence intact. It acknowledges the temptation to flatten the ranked candidates into one confident D4 because the form seems to want that, and says to resist it. Where the leading candidate is not clearly ahead, D4 says so and names the test that would settle it. The skill's reasoning is that a customer reading a stated confidence and a verification plan is being told the truth about where the investigation stands.